**Accept terms** for Enterprise Frontier Safeguards (EFS, beta on Claude Platform) can be found in two places. Check the Claude Console first: open the Programs page at https://platform.claude.com/settings/programs and look on the **Enterprise Frontier Safeguards** card. When the button isn't there, sign in to the Verification Portal at https://portal.anthropic.com, select your organization, and click it there. Know the side effect before clicking: acceptance turns on the Compliance API for your organization and for any other eligible organization linked to your Verification Portal profile.